**Q: My Agent Skills folder is called `report-tools`, but I'd like the skill's name to read "Report Builder". The name is just a display label, right?**

No, the `name` field in `SKILL.md` frontmatter is required and tightly constrained. It must match the name of the parent directory, so a skill in `report-tools/` needs this line:

```yaml
name: report-tools
```

"Report Builder" also fails on its characters. An Agent Skills name must be 1-64 characters long and may use only lowercase alphanumeric characters (`a-z`, `0-9`) and hyphens, which rules out capitals and spaces. It can't begin or end with a hyphen, and it can't contain consecutive hyphens (`--`). If you prefer the other wording, rename the directory to `report-builder` and set `name: report-builder`.